Before routing an agent to Claude Haiku 5.5, check three parts of the request that each lead to a 400. First, effort must not change per message while thinking is turned off. Second, the request can't ask for server-side fallback, which this model lacks, so the `fallbacks` list has to go. Third, on Google Cloud and the Claude API the computer tool can't be declared as `computer_20250124`. The type to send for Claude Haiku 5.5 there is `computer_toolset_20260801`.